`tunnel-client` needs the forward proxy's certificate authority (CA) whenever a TLS-intercepting proxy inspects every connection of the MCP tunnel stack in Claude Enterprise. Whether `tunnel-gateway` needs it too turns on the setup token. An install that uses one, or a running install whose CA came from the setup component, builds both images, while an install with its own certificates and no setup token stops at the client image. These rules belong to the "Inspect all connections" choice, which lets the proxy read both tunnel tokens and should be used only when you trust it with them.